A furniture manufacturer has built an internal maintenance helper that answers technicians' questions about factory machines. It calls Claude in Microsoft Foundry. The company holds approval for an Anthropic program, but the developer sees no way for Anthropic to know that the Azure usage belongs to the company.

The fix is to link the Azure subscription. A linked cloud account is one that an organization has proved it administers, which lets its Anthropic programs apply there. An Azure subscription link covers a single platform, Claude in Microsoft Foundry. The developer enters the subscription ID in the Verification Portal, where organizations request Anthropic's programs, and a subscription admin runs the setup in Azure. The program works only if Foundry offers it.

A different route applies when a company's own customers use Claude through its product on Foundry. That company doesn't link the subscription itself; its Anthropic account team links the Foundry organization.